**Q: We finally have an eval for our Claude API app. Is working through the cost report's shortlist the only way forward, or can something look for savings by itself?**

You have two routes. The first stays inside `/claude-api cost-optimize`: its validation step measures the ranked shortlist of cost levers against your eval, one change at a time, keeping or reverting each.

The second is a separate command, given a cost goal:

```
/claude-api hillclimb
```

Run it with the goal "Cut cost per request" and it conducts its own search. The difference is what gets tested: the first route measures the levers your report already identified, while `/claude-api hillclimb` searches for itself. Both depend on the project having an eval.